Ten minutes before her train, Amara, a freelance mobile developer, is still at her terminal. She wants to kick off a dependency update in a client's project now and then follow up on it from her phone during the ride.

For starting a task locally and continuing it on mobile, the best option in Claude Code has two steps. First, she runs this command in the terminal:

```bash
claude --cloud
```

Second, she picks the task up in the Claude mobile app. Claude Code also supports the opposite direction: a long-running task started on the web or in the Claude mobile app can be pulled into the terminal with `claude --teleport`, which requires a claude.ai subscription. For Amara's case, going from desk to phone, the pairing is `claude --cloud` first and the Claude mobile app afterward.